Rafael, a restaurant owner, has Claude turn supplier price lists into an order sheet each week. He would like to save the routine so that Claude does it the same way every time, but he is staring at an empty file, unsure what to type first.

He is about to write a custom skill, a folder with a `SKILL.md` file of instructions that Claude loads when a task matches the skill's description. The way to start is to write down the task in one sentence, then write what a good result looks like. The sentence becomes the skill's `description`, and the rest becomes the instructions. Rafael's sentence might be "Turn supplier price lists into the weekly order sheet."

If he would rather have help, he can ask Claude to use the skill-creator skill to draft the skill with him, then edit what it produces.